The Claude Platform on AWS gateway denies any public Claude API route that has no entry in the platform's route-to-action mapping. That mapping assigns an AWS IAM action in the `aws-external-anthropic` namespace to each supported method and path, for example `CreateInference` for `POST /v1/messages` and `ListModels` for `GET /v1/models`. A route absent from it is not available on Claude Platform on AWS, even though it is a public route of the Claude API.